Telemetry from Claude for M365 is reaching Gareth's observability stack, yet no prompt or tool output shows up in it. At his previous job the same kind of setup captured everything, so he has started looking for a parsing bug.

The cause is where the collector is named. Gareth's custom OpenTelemetry collector comes from an administrator-managed settings document, such as the one the Enterprise Admin Console delivers. A collector named that way receives only the kinds of content the document selects. If the document selects none, no conversation or tool content arrives.

He should check which content kinds the settings document selects and have the wanted ones selected there. His earlier experience fits the other routes: a collector set in the claude.ai admin console, in the manifest, in Entra ID claims, or by a bootstrap endpoint receives prompt content and tool inputs and outputs.